**Tired of re-exporting data into my sheet every time it changes. Any fix in Claude Sheets?**

Use connected sheets. In Claude Sheets, the spreadsheet feature where Claude builds trackers, budgets and models from a chat, a connected sheet lets you fill a tab from a connector, meaning a link between Claude and an outside data source. Once the tab is filled, you refresh it with a click, and you no longer need to export the data again. Anthropic introduced connected sheets as one of the features available when it announced that Claude Sheets was generally available and rolling out on all plans.